**A four-step workflow for writing tests in a Claude Code skill**

Four steps make up the test-writing workflow that the claude-code-setup plugin's skills reference offers as an example. Claude first analyzes the source file, then identifies the functions or methods to test, next generates tests matching project conventions, and finally places them in the appropriate test directory. The thing to test is supplied by the user as an argument, which fills the `$ARGUMENTS` placeholder in the line `Generate tests for: $ARGUMENTS`. This workflow belongs to the example skill called `gen-test`, published in the anthropics/claude-plugins-official repository.